The operations dashboard of an esports commentary generator needs two things from failed Claude calls: a broad category for its charts, and an exact cause for one alert that pages the finance lead when spending is stopped.

The Claude API Rust SDK, which is in beta, identifies an API error at both levels. `error.kind()` returns an `ApiErrorKind`, such as `ApiErrorKind::RateLimit`, which suits the charts. `error.error_code()` pinpoints a specific failure, such as `anthropic::error::ErrorCode::EnforcedSpendLimitReached`, which suits the alert. Both are read from the error held in the `CallError::Api` variant.

```rust
use anthropic::{ApiErrorKind, CallError};

if let Err(CallError::Api(error)) = client.messages().create(params).await {
    if error.error_code() == Some(&anthropic::error::ErrorCode::EnforcedSpendLimitReached) {
        eprintln!("Spend limit reached: {error}");
    } else if error.kind() == ApiErrorKind::RateLimit {
        eprintln!("Rate limited: {error}");
    }
}
```

Neither test looks at the message text, which should never drive the logic.